**Caching's place in the order of a latency search**

Caching comes ahead of the model x effort x thinking sweep in a measured latency search on the Claude API. The test is a repeated timing of one representative request shape, cold against cached. When caching is kept, it joins the baseline, the reference setup included in every pass over the eval's tasks. Being kept on timing does not excuse it from the eval: if the search was what turned caching on, the first pass also carries one baseline without it.